A strict tool whose schema lists `city` before `country` can still receive `country` first from Claude Opus 5.6. Any field of a strict tool's input can appear at any position, and optional fields in structured outputs can move around as well. A parser that treats the first value as the city would then get the wrong data. Code that handles these responses should read values by key.